**An IPv6 host fails the Inference hooks connection test**

An IPv6 address as the host of an AI security server URL makes **Test connection** in Claude Enterprise Inference hooks report "Private or internal IP", the same result given for `localhost` and for private or internal IP addresses. A hostname that merely resolves to a private address gets a different label, "Transport error", which also covers failed DNS resolution, a failed TLS handshake and a failed connection. A URL that doesn't pass the structural check yields "URL rejected", fixed by using `https://` on port 443.